**Q: So one call to Common Room's action log right after launch gives the final outcome for every contact?**

Not reliably, for two reasons. First, a run can hold up to 1,000 contacts, so the contact-actions skill in the Common Room plugin has Claude read `commonroom_list_action_logs` with the runId (the run's identifier) and follow `nextCursor` until `hasMore` is false. Second, outcomes arrive after the run starts, so an early read may show contacts as pending. If most are pending, the skill tells Claude to say so and offer to check again.